A developer who needs address verification on a checkout form, geocoding that converts addresses to coordinates, or a driving route between two addresses shown on a map can ask Claude for help adding it to the project. The same goes for a places search autocomplete or an interactive map in a web app. These five requests are the example prompts listed for the Amazon Location Service plugin in the Claude plugin marketplace, and making such a request is how the plugin is used.